**Blocking the creation of API keys with compliance access**

A parent organization can prevent its own owners and admins from creating API keys that have compliance access. This restriction concerns key creation only. Keys that already exist are left untouched, and so are keys that belong to the organizations under the parent. Anthropic's Compliance API logs a change to this setting as a `parent_organization_settings_updated` activity in `GET /v1/compliance/activities`, and the matching entry in that activity's `updates` array has the type `compliance_keys_disabled`.